**Q: `browser_batch` timeout in Claude in Chrome is 60 seconds, right?**

That was the old figure. Claude Code 2.1.290, released October 5, 2026, raised it to 90 seconds. With that improvement to Claude in Chrome, a `browser_batch` call gets 90 seconds, up from 60, before it is reported as timed out.

In practice, a `browser_batch` call that needs 75 seconds fell outside the earlier 60-second allowance but fits within the 90 seconds introduced in 2.1.290. A call that runs past 90 seconds is still reported as timed out. Check which version of Claude Code you have with `claude --version`.